**How do I create a cloud environment with restricted network access?**

I'm new to Claude Managed Agents. Sessions seem to need an environment ID, and I want one with limited networking. What does that call look like in the C# SDK?

**Answer:** Call `client.Beta.Environments.Create` with a name and a cloud config whose `Networking` is a `BetaLimitedNetworkParams`:

```csharp
using Anthropic.Models.Beta.Environments;

var environment = await client.Beta.Environments.Create(new()
{
    Name = "my-dev-env",
    Config = new BetaCloudConfigParams { Networking = new BetaLimitedNetworkParams() },
});
```

`BetaCloudConfigParams` makes it a cloud environment, and `BetaLimitedNetworkParams` selects limited networking. Managed Agents is in beta, and the method adds the beta header for you. Run this in a setup step, save `environment.ID`, and supply it as `EnvironmentID` when you create sessions.